**Annotated log: an Activity Feed consumer reads upload labels**

The lines below come from a team's own program, which reads the Compliance API's Activity Feed for a Claude Enterprise organization and logs each upload's `purview_sensitivity_labels` result. That field, in beta, reports a file's Microsoft Purview sensitivity labels at upload, and its `type` says whether Anthropic read them.

```text
1 claude_file_uploaded             type=found          labels=2
2 claude_project_file_uploaded     type=found          labels=0
3 claude_project_file_uploaded     type=not_checked
4 claude_file_uploaded             type=unreadable
5 claude_file_uploaded             type=not_applicable
```

The program subscribes to three activity names, the ones that can carry labels: `claude_file_uploaded`, `claude_project_file_uploaded`, and `claude_project_document_uploaded`.

**Line 1.** Two labels were found, though the list may not be complete, and it never exceeds 16. The log shows no names because the Activity Feed omits `label_name`, the name stored in the file. File metadata and chat messages can return it.

**Line 2.** An empty `labels` list is a valid result under `found`.

**Line 3.** Anthropic either didn't read the labels or didn't finish reading them. A file over 30 MiB is one cause. The program also logs this value for any `type` other than the four known ones, since unlisted types are to be treated as `not_checked`.

**Line 4.** Anthropic couldn't read a label. Typical cases are an older-format Office file, a password-protected one, or a damaged one.

**Line 5.** The upload was a kind of file that Anthropic doesn't read labels from, such as an image.

Lines 2 and 3 explain why the team reads the feed at all. For project files, Get file metadata and Get chat messages always leave the field absent or `null`, while the Activity Feed might show the label.